**What small batches do for financial analysis with Claude**

Small-batch analysis is the practice of giving Claude a few companies at a time, for example groups of 5-10, instead of a whole list in one request. It has two benefits. Each batch receives thorough analysis, and the initial findings give you a chance to refine your criteria before Claude moves to the next group of companies.